**Q: How does Genspark's CTO explain the difference between the old workflow system and the Super Agent to a layperson? And what does he think it means for competition?**

Kay Zhu uses a transport comparison in Anthropic's Genspark customer story. The old architecture of predefined workflow nodes was like a train on a rail: "If everything goes well, the train runs very fast. But if something goes wrong, the train gets flipped." The Super Agent, Genspark's Claude-driven agent, is "more like an experienced driver with a GPS and a goal in mind," one who tries every means to reach the goal and finds a way out when detours or obstacles appear. On competition, Zhu's view is blunt. "Nobody really has a moat anymore," he said. "The moat is execution speed."